**Q: Total beginner here. Do I choose where Claude runs inference in my code, or somewhere in my account settings?**

Either works with the Messages API. In code, add the `inference_geo` parameter, with the value `"us"` or `"global"`, to an individual `POST /v1/messages` call. That choice applies to that one request and needs a Claude 4.6 or later model, since earlier models return a 400 error.

In settings, each workspace has a `default_inference_geo`, which is the fallback used whenever a request leaves the parameter out. You can set it in the Claude Console or through the Admin API. The two combine: a request can override the default with any other geo that the workspace allows. On Claude Models on Google Cloud (Anthropic managed), the workspace default is fixed at `"global"`, so there you use the per-request parameter.